Summary indexed documents and fine-tuning are both advanced techniques for legal summarization with Claude, yet they address separate problems. The first is a retrieval-augmented generation (RAG) approach for exploring a large collection: Claude summarizes each document and ranks the summaries against a query. The second retrains Claude on a custom dataset so that it generates better summaries for a specific use case, and it is currently offered only through Amazon Bedrock.